Show notes for a podcast network come from Claude Sonnet 5, which rereads a long cached style guide for every episode. The producer asks whether stepping up one Sonnet version will disturb the cost spreadsheet or the carefully chosen intensity settings.

Claude Sonnet 5.5 succeeded Claude Sonnet 5 at the same $2 input and $10 output per million tokens; the price that differs is cache reads, at $0.10. The tokenizer is unchanged, so token counts in the spreadsheet hold, and the model has 1M context and 128K max output.

The settings deserve a retest. Adaptive thinking is on by default and effort defaults to `high`, but the effort levels on Claude Sonnet 5.5 are recalibrated. The move also brings five breaking API changes. Claude Sonnet 5.5 is the previous Sonnet and still served; Claude Sonnet 5.6 is current.